**I'm new to this. Am I right that I can just describe in ordinary words what I want modeled, and Claude handles it in Autodesk Fusion?**

Yes, that matches what the Autodesk Fusion listing in the Claude marketplace calls session-based modeling. Through the Fusion MCP server, which connects Claude to a live Fusion session, you use natural language prompts to work on three kinds of things: 3D geometry, sketches, and features. For each of them you can create, modify, and inspect. A prompt might ask Claude to make a new sketch, change a feature that already exists, or look at a piece of 3D geometry, and the work takes place in the Fusion session that is open on your machine.